The treasurer of a community theater, Mei, has been asked what a ChatGPT Ads push for the spring season might cost at a modest level and at a higher one. The board hasn't approved any spending yet, so she wants numbers to discuss without money moving or the draft campaign being touched.

In the OpenAI Ads Optimizer plugin by Automations.app, the budget-pacing-scenario skill constructs bounded hypothetical spend scenarios. It does not initiate payments and does not change campaign settings, so Mei can lay out the lower and higher cases for the board while the account stays untouched. The scenarios are hypothetical, so she should present them to the board that way. The plugin, listed in the Claude marketplace, offers independent educational skills and is not affiliated with or endorsed by OpenAI.